A bootcamp instructor is preparing a live demo from a library she cloned an hour ago. She has installed the dependencies and picked a sample script, and she asks her teaching assistant whether she can simply run it or whether something has to happen first.

One step has to come first. In anthropics/anthropic-sdk-typescript, the repository of the Anthropic SDK for TypeScript, the scripts in `examples/` import the package by name. According to the repository's CONTRIBUTING.md, that name resolves to the built output, so the package must be built before an example is run:

```sh
$ pnpm build
$ node examples/<your-example>.ts
```

The build writes its output files to `dist/`. Once `pnpm build` has finished, the import has something to resolve to, and she can run the example against the API. Node.js 22.18 or later runs the TypeScript file directly.